A principal investigator opens the output directory that a student left after an overnight RNA sequencing run. He wants the quality summary first and the alignment files second, and he doesn't know where either one is.

The reference page for nf-core/rnaseq 3.22.2 in the nextflow-development skill of Anthropic's Bio-Research plugin describes a `results/` directory with three folders. The quality control summary is `multiqc_report.html`, inside `multiqc/`, so the path he opens first is `results/multiqc/multiqc_report.html`.

The alignments are the `*.bam` files in `star_salmon/`, a folder that shares its name with the default value of `--aligner`. That folder also holds two tables: `salmon.merged.gene_counts.tsv`, with raw counts for DESeq2, and `salmon.merged.gene_tpm.tsv`, with TPM values. The third folder is `pipeline_info/`. The name `results` matches the `--outdir results` setting in the reference's minimal run command.